A developer adds a keyword argument to a method in the Anthropic SDK for Ruby (the `anthropic` gem), sees the checkers pass, and is surprised when a reviewer says the change is incomplete. The SDK's generated code exists three times, and each copy has its own readers. The Ruby code with YARD documentation comments in `lib/` is read by Solargraph. The Sorbet signatures in `rbi/` are read by Sorbet and Tapioca. The RBS signatures in `sig/` are read by Steep and ruby-lsp.

No tool compares either signature set with `lib/`. `steep check` validates `sig/` on its own, and Sorbet reads `rbi/` and `examples/`. Code review keeps the three in agreement, and the repository's CLAUDE.md says it regularly catches a keyword present in `lib/` but missing from a signature, or a documented block signature that doesn't match what the code yields.